To save time later, Gabriel lists every tool server his property management company operates in a new agent's definition, including several that he has not yet set up as tools. The request is rejected.

Claude Managed Agents on Amazon Bedrock declares such connections in `mcp_servers`, the optional array of MCP servers on the beta Create Agent endpoint (`POST /anthropic/v1/agents`). Every server in that array must be referenced by an `mcp_toolset`, the entry in `tools` that configures the tools coming from one of those servers. Unreferenced servers are rejected, which explains Gabriel's failure.

He can fix it by adding an `mcp_toolset` in `tools` for each server, or by removing the servers that the agent does not use. Two more rules apply to the list: it holds at most 20 servers, and their names must be unique within the array.